**I maintain an MCP server and want to check whether something I rely on was dropped from the protocol. Where would that be written down?**

Look in two places. When a feature is removed from the Model Context Protocol (MCP) specification, the removal is entered in `changelog.mdx` under the "Removed" heading, a standing heading alongside "Deprecated" and Major/Minor/Other. It is also recorded in the deprecated registry, `docs/specification/draft/deprecated.mdx`, which is the single list of every feature in a Deprecated or Removed state. The registry is the quicker check when you know the feature's name but not when it went away. A Removed feature stays documented in the Final revision in which it last appeared.